**Push when Claude decides and Push when actions required**

**Push when Claude decides** and **Push when actions required** are two settings in Claude Code's `/config` menu that control mobile push notifications for Remote Control sessions. **Push when Claude decides** turns on proactive notifications. **Push when actions required** turns on notifications for permission prompts and questions. You can enable either setting alone or both together. Run `/config` in your terminal to change them.